The `retrieve` method on `client.messages.batches` supplies the current `processing_status` of a Message Batch in the Claude API Ruby SDK, which makes it the basis of a polling loop. One line does the job: sleep for 60 seconds, and repeat until the status is the Symbol `:ended`. A batch can take up to 24 hours, so the loop may run for a long time.

```ruby
sleep 60 until client.messages.batches.retrieve(batch.id).processing_status == :ended
```